From cheapest to most expensive per million tokens, one Opus model charges $0.50 to read from the prompt cache, $5 for input, $6.25 for a 5-minute cache write, $10 for a 1-hour cache write, and $25 for output. Sending requests through the Batch API halves the input and output rates, which brings them to $2.50 and $12.50. These figures are the prices of Claude Opus 4.6.